Read and Send iMessages, a Claude extension for macOS, operates Apple's Messages app by means of macOS automation features. Access is not automatic. Before the extension can reach Messages or Contacts, macOS shows security prompts, and the user must give explicit permission through them.